**Design note: what the engineering lead keeps and what it hands off**

This note describes a coding team built on Claude Managed Agents (beta) as a multiagent session. One coordinator, the Engineering lead, works with two specialist agents: a Concurrency reviewer and a Test writer.

*Sequence.* The lead writes the change itself. It then delegates in parallel: three Concurrency reviewer threads receive the changed paths and the invariants, and the Test writer receives the module path and the test command. One rostered agent can be spawned many times, so a single reviewer definition supplies all three passes. As reports arrive, the lead merges them, drops duplicates and confirms each finding against the code before acting on it. After fixing, it asks the Test writer to re-run. Design decisions and the final summary are never delegated.

*Scaling up.* The lead's `system` prompt names a cutoff. Once a change spans more files than three reviewers can cover, the lead starts a workflow run, the mechanism for work with many pieces, that assigns each file to a Concurrency reviewer.

*A second lead.* Listing `{"type": "self"}` in `subagents.predefined_agents`, beside the specialist IDs, lets the lead spawn its own copy to take ownership of one independent change.

*Test writer tools.* This agent must add files and run tests, so it keeps the whole toolset minus web access. In Python:

```python
tools=[{"type": "agent_toolset_20260401",
        "default_config": {"enabled": True, "permission_policy": {"type": "auto"}},
        "configs": [{"name": n, "enabled": False} for n in ("web_fetch", "web_search")]}]
```